**Deciding a pending spend limit increase request on the Claude Platform**

To approve or deny a pending spend limit increase request through the Claude Platform Organization API, send a `POST` to `/v1/organizations/spend_limit_increase_requests/{spend_limit_increase_request_id}` followed by `/approve` or `/deny`. These are Approve Spend Limit Increase Request and Deny Spend Limit Increase Request. A `GET` on that path without a suffix retrieves the one request (Get Spend Limit Increase Request). To see requests ordered most recent first, use `GET /v1/organizations/spend_limit_increase_requests`, named List Spend Limit Increase Requests.